# Lab exercise: observe a browser driver at work

**Goal.** See two limits of Claude's browser use tool (`browser_toolset_20260801`) first-hand. The tool lets Claude operate a browser that your application runs, and a driver is the code that controls that browser.

**Setup.** The Python and TypeScript SDKs include a browser toolset class, in beta. You either begin from a partner's driver or write your own, and the SDK runs the loop and whichever checks you configure. For study, read the example at `github.com/anthropics/claude-quickstarts/tree/main/browser-toolset`. It is a minimal driver in Python and TypeScript that controls Chromium over the Chrome DevTools Protocol. Treat it as teaching material, since it is not production code.

**Part 1: streamed input.** Stream a Messages API request that declares the toolset, and ask Claude to open a page. Count the `input_json_delta` events that carry the `input` of one member tool call, such as `navigate`.

*Expected result:* one. The browser use tool streams whole inputs only, so a member's `input` is delivered complete in a single `input_json_delta`. An interface built to show a URL appearing piece by piece has nothing partial to display.

**Part 2: late attachment.** Using a driver that implements the `read_console` and `read_network` members, load a page in a tab first and attach your automation afterward. Then have those two members called.

*Expected result:* console messages and network requests from before the attachment are missing. Both members depend on your browser automation. Their reports begin at the moment it attached to the tab and include only what it is able to capture.

**Question.** A page logs an error during its first load. When must the automation attach for `read_console` to report it? *Answer:* before the error is logged, and the automation must be able to capture it.